**Q: Claude only runs inside our company: staff use it to summarize meetings and draft reports. Should we be creating Claude API user profiles for this?**

You can skip them. If your own company is the only one using Claude, you don't need user profiles. The feature is for organizations whose customers, called "end customers," use Claude through the organization's product or platform. In that arrangement, every customer's requests arrive under the organization, and user profiles let Anthropic tell each customer's traffic apart. What decides the need is who the requests are for. If you later open a Claude-based product to your customers, their requests are end customer traffic and user profiles become relevant.